**A conversation about Docker Compose and the Claude Enterprise MCP tunnel stack**

Priya had only run the MCP tunnel stack with Helm, so she asked Tomas what changes on Docker Compose.

"Say a host already has an install called `mcp-tunnel` and I want another, `mcp-tunnel-3`," she said. "On Helm that name goes on the release and the namespace. Where does it go here?"

"On the directory," Tomas answered. "Compose names a project after its directory, so the one holding `docker-compose.yaml` is called `mcp-tunnel-3`. Then you use that name instead of `mcp-tunnel` in every step and command for the new install, in setup and later, but never for the old one."

"On Helm I also use a new directory, so the first install keeps its `values.yaml` and `rendered.yaml`."

"So both tools end up with a separate directory per install, for different reasons."

She moved on to registries. On Helm she had listed her pull Secret under `imagePullSecrets` and set `repository` under `gateway.image` and `tunnel.client.image`. Tomas said that Compose finds the copied images through `.env`, where she would set `PROXY_IMAGE` and `TUNNEL_CLIENT_IMAGE`.

Her last question concerned images built with a forward proxy's certificate authority (CA) added. "Do I redo the whole forward proxy setup to refresh them?"

"No. Repeat just the five steps for adding the forward proxy's CA to the images, and pinning the digests is part of them. You do that before every upgrade, before the forward proxy's CA changes, and again after it has changed."